# Questions and answers on the dpa-review skill's checks and output

The dpa-review skill belongs to the privacy-legal plugin in Anthropic's claude-for-legal repository and reviews Data Processing Agreements (DPAs).

**Why does a contract review look at the privacy policy?**
The skill's reasoning is that the DPA a company signs can't promise something its privacy policy doesn't cover, and vice versa.

**What does that check ask?**
It asks three questions. Are the DPA's processing purposes listed in the policy? If the policy states "we never sell data", does any DPA clause look like a sale under CCPA? If the policy names subprocessor categories, does the DPA's list match them?

**Which document is usually at fault?**
According to the skill, a mismatch usually means the policy is stale and not that the DPA is wrong. Claude is told to flag it either way, since one of the two needs fixing.

**Where do the findings appear?**
They have their own part of the review memo, after a two-sentence bottom line with 🟢🟡🟠🔴 issue counts and the term-by-term analysis. Consolidated recommended redlines and "If they won't move" come afterward.

**What sits at the top of the memo?**
First comes a work-product header, which varies by user role and is drawn from `## Outputs` in `~/.claude/plugins/config/claude-for-legal/privacy-legal/CLAUDE.md`. The direction (processor or controller), the review date and the DPA's status as attached to an MSA or standalone follow.

**Why does the skill ask for small redlines?**
It regards a redline as a negotiation artifact and not a rewrite, so it asks for the smallest possible granularity. Swapping out a whole clause is aggressive, obliges the counterparty to read it all again and discards acceptable drafting. Surgical changes show specific asks and are faster to read, understand and accept.